**Fallback plan after moving a chat app to Claude Haiku 5.5**

*We're switching our streaming support chat to Claude Haiku 5.5. Will refused answers still get retried on a second model?*

Only partly. Fallback continues a refused request on another model, and it comes in two forms. Server-side fallback, where the retry happens inside the Claude API, isn't available on Claude Haiku 5.5. Client-side fallback, where the SDK does the retry, is the remaining option, but on Claude Haiku 5.5 it retries only some of the refusals that occur in a stream. Which ones are covered is listed separately for each SDK in the client-side fallback reference, so check the entry for your language.

Keep your own handler for the rest: when a stream ends with `stop_reason` `"refusal"`, replace the partial text and remove the declined turn from the history.